`system_status` is the resource name in the OAuth scopes for single-status operations in the Agent Statuses group of the Zoom Contact Center API. The granular scopes reference in the Zoom plugin, part of Anthropic's knowledge-work-plugins repository, assigns one scope to each operation:

| Endpoint | Scope |
|---|---|
| Get a system status | `contact_center:read:system_status:admin` |
| Create a system status | `contact_center:write:system_status:admin` |
| Update a system status | `contact_center:update:system_status:admin` |
| Delete a system status | `contact_center:delete:system_status:admin` |

Only the action word changes from one row to the next.